Tomás leads a small backend team and has to recommend a message queue by Friday. His method so far is twenty browser tabs and a notes file where he pastes quotes, loses their links, and cannot remember which claims two sources agreed on.

Claude Code's `/deep-research <question>` command handles this kind of job. It is a workflow that fans out web searches on the question, fetches the sources, cross-checks them against each other, and synthesizes a report with citations.

He types the command at the start of a message in a Claude Code session, and the text after the command name becomes the question:

```
/deep-research How do popular open-source message queues compare on delivery guarantees?
```

The result is a cited report, which replaces his file of unattributed quotes.